# Decision Guide: Where to Put Instructions for Claude on Amazon Bedrock

**Is the instruction about how the assistant should behave overall?** Express it as a role in a system prompt. Telling Claude to act as a particular type of professional gives consistent answers shaped by that profession's mindset and limits, and it spares you from writing a rule for every situation.

**Are you worried about off-topic requests?** A role handles these too. With a system prompt that makes Claude an AWS cloud support specialist, a request for a bread recipe receives a polite refusal delivered in character, with no dedicated rule about cooking.

**How do you deliver the role on Bedrock?** Use the top-level `system` parameter of the `converse` function. In Python, with a Bedrock `client`, a Claude `model_id` and the conversation in `messages`:

```python
system_prompt = """
You are an AWS cloud support specialist. Your job is to answer user queries related 
to cloud hosting services on AWS.
"""

response = client.converse(
    modelId=model_id, 
    messages=messages, 
    system=[{"text": system_prompt}]
)
```

**Were you planning to insert new system instructions in the middle of the conversation history?** The answer depends on the platform. Anthropic's Claude API lets some Claude models take a mid-conversation system message, which is an entry with the `system` role placed in the `messages` array instead of a change to the top-level field. Amazon Bedrock lacks this option, so a Bedrock application sets its system instructions through the top-level `system` parameter on every `converse` call.